The message `Tool names must be unique` tells a Claude Messages API developer that two entries in `tools` carry the same name. It arrives as a 400 `invalid_request_error` before Claude is called. One pairing that produces it is the wait tool for async tools alongside a custom tool named `wait`. Because the wait tool is always called `wait`, the custom tool is the one that gets a new name. Its earlier calls in `messages` need the new name as well.